**Our vendor portal has no connector. Guess that data's off-limits to Cowork?**

Not necessarily. When a tool has no connector, such as an internal dashboard, a vendor portal, or a web app behind a login, Claude in Chrome serves as the bridge for Claude Cowork. Claude in Chrome is a browser extension that lets Claude read pages and interact with them directly, so a missing connector doesn't put the data out of reach. One caveat applies: Claude in Chrome may not be available on some enterprise plans, so if you're on an enterprise plan, it may not be an option for you.